A freelance developer has been hired by a small gym to let members pay through the gym's website. The owner has already chosen GoCardless as the payment provider, but the developer has never worked with its API and would like help while building, without leaving the Claude conversation where the rest of the project is being planned. The GoCardless plugin, listed in the Claude marketplace on claude.com, is made for this job. Its stated purpose is building GoCardless payment API integrations, meaning code that connects an application to GoCardless's payment API. The listing describes it as giving intelligent, context-aware guidance for building those integrations directly from Claude. To start, the developer opens the GoCardless page at claude.com/marketplace/plugins/gocardless and selects "Add to Claude."